The worker-classification skill, part of the employment-legal plugin in Anthropic's claude-for-legal GitHub repository, classifies a proposed worker engagement as one of four types: employee, independent contractor (IC), temp or vendor. It runs the classification tests that apply in the relevant jurisdiction and flags misclassification gaps, meaning places where the intended arrangement differs from what the facts actually support. The skill is for prospective use only. For relationships that already exist, it directs the user to consult counsel.